**Q: Hi! I'm writing a least-privilege IAM policy for Claude Platform on AWS. Must I use `AnthropicFullAccess` to see Access Transparency events?**

No. `AnthropicFullAccess` includes both required permissions, but your own IAM policy works if it allows them:

- `UpdateComplianceSettings` for the **Compliance API** toggle
- `ListComplianceActivities` for reading the Activity Feed

Access Transparency events record human access to your covered content by Anthropic personnel, and you can read them only while the Compliance API is on. On Claude Platform on AWS, sign in to the Claude Console from the AWS Console with the Admin role. Open the Compliance page at platform.claude.com/data-controls/compliance and turn on the **Compliance API** toggle. Then read the feed, where the events have the type `anthropic_access`.